**Q: My client waits for `agent.thread_message_received` after a workflow run finishes, so I know the agent got the outcome. It hangs forever. Why?**

That event isn't coming from the run. In Claude Managed Agents dynamic workflows (beta), a run's end reaches the agent off the stream. After `workflow_run.status_ended`, the server sends the agent an ending notice, and the agent takes a turn on it. The notice is not an event on any stream, so there is nothing for your client to match.

Drop the wait on `agent.thread_message_received`. You can observe `workflow_run.status_ended` and the events of the turn that follows. One exception: a run ended by the session being archived or terminated gets no notice and no turn.